# Worked example: mixing effort levels in one Claude Fable 5.2 coding session

A developer uses Claude Fable 5.2 through the Claude API to plan a large refactor and then carry it out overnight. Effort, the setting that determines how much the model thinks and how long a turn takes, does not have to stay fixed for the session.

**Phase 1: planning at `medium`.** The developer trades short messages with the model about the design. Interactive coding, chat, and everyday knowledge work are what `medium` suits on Claude Fable 5.2. Running this phase at `high` would slow the simple exchanges, because at `high` and above Claude Fable 5.2 thinks before almost every reply, a reply to a greeting included. Asking it to skip the thinking is a poor remedy: in Anthropic's testing, an instruction to answer directly without deliberating didn't stop thinking at `medium` and above. Lowering effort for basic turns is the recommended response when they are slow or costly.

**Phase 2: execution at `high`.** Once the plan is settled, the developer raises effort. Hard coding, research, agentic work, and long unattended runs belong at `high`, where Claude Fable 5.2's turns last noticeably longer than at `medium`.

**Making the switch.** Per-message effort, a beta feature enabled with the `mid-conversation-output-config-2026-07-01` header, changes the level inside a conversation and keeps the prompt cache. The change stays in force until another change replaces it, so the developer sets `high` once for the whole overnight run.

**Without the beta feature.** Per-message effort is not available on every platform. Where it is missing, the developer sets a new top-level `effort` value on the next request and accepts that this can invalidate the cached messages.